**A designer checking a mockup asks**

*Need the hex for the Claude logo on the OAuth buttons. I have a note saying billing uses a different shade from sign-in. Is that right?*

The note is wrong: one value covers both. In Anthropic's samples for Claude Platform OAuth (beta), the logo is `#D97757` on the sign-in button and on the Linked billing button. The logo is an inline SVG with a single `<path>`, and the color is that path's `fill` (path data shortened here):

```html
<path fill="#D97757" d="..."/>
```

Keep the value as it is in your mockup. The only parts of the button's look that you may change are its size and the choice of the light or dark button.